**Showing one memory's text in an internal dashboard**

*When someone clicks a row in our dashboard, we want to display what the agent wrote in that memory. We use Claude Managed Agents and the Python SDK, and each row already stores the memory's ID. What's the call?*

Use `retrieve` with the memory ID first and the store ID as a keyword. The text is on `mem.content`:

```python
mem = client.beta.memory_stores.memories.retrieve(memory_id, memory_store_id=store.id)
print(mem.content)
```

Here `memory_id` is the `mem_...` ID from your row, and `store.id` is the `memstore_...` ID of the memory store that holds it. `retrieve` defaults to `view="full"`, so content is included without an extra argument. Memory stores are in public beta. If `client.beta.memory_stores` is missing from your client, upgrade to the latest SDK release.